**I've run OpenTelemetry pipelines for years and want Claude Code and Cowork events in our own tooling. Any catches under the unified HIPAA configuration?**

There are two. OpenTelemetry does send local Claude Code and Cowork events to your own tools, but the exported data isn't covered by your Business Associate Agreement (BAA) with Anthropic.

The second catch is the default content. Cowork events include prompts, responses, and tool inputs by default, and those may contain protected health information (PHI). Your IT team can turn this content off on each computer in your Claude Enterprise organization.